The `user` message that returns tool results also carries the user's own mid-task input on Claude Sonnet 5.5 and Claude Haiku 5.5. In a Claude Messages API agentic loop, add the words as a `text` block after the last `tool_result`. Notices from the application, such as reminders, go in a `role: "system"` message after this `user` message. A notice must never share a block with the user's words.

```json
{
  "role": "user",
  "content": [
    { "type": "tool_result", "tool_use_id": "toolu_01", "content": "12 passed, 0 failed" },
    { "type": "text", "text": "Also update the changelog before you finish." }
  ]
}
```